**Chunking in traditional RAG**

Traditional Retrieval Augmented Generation (RAG), the pattern that lets Claude use a document corpus when answering, typically breaks each document into smaller pieces called chunks. The purpose of this splitting is efficient retrieval. For many applications the approach works well. Its weakness appears when an individual chunk does not carry enough context on its own, which can lead to problems in the retrieval system.